Guessing argument names has cost an afternoon for a developer defining a pottery studio's kiln-booking agent in Terraform. What is needed is a reference for each resource and one configuration that is known to work.

The Anthropic Terraform provider (beta) documents its arguments per resource in two places. One is the resource's page on the Terraform Registry at https://registry.terraform.io/providers/anthropics/anthropic/latest/docs. The other is `docs/resources/` in the GitHub repository at https://github.com/anthropics/terraform-provider-anthropic. The same repository holds working configurations in `examples/`.

Setup and the behavior of each resource are covered by the Terraform provider docs on platform.claude.com, which link onward. Claude API request bodies are a poor substitute for these references, because the shapes can differ. An agent's `tools` entries, for instance, are keyed by type in Terraform, as in `{ agent_toolset_20260401 = {} }`.